The body of `SKILL.md`, the main instruction file of an Agent Skill on Claude Platform, is Markdown. It can mix headings, code examples and links to files bundled with the Skill. This PDF example gives a Python quick start using `pdfplumber`, then hands advanced detail to a linked file:

````markdown
# PDF Processing

## Quick start

Use pdfplumber to extract text from PDFs:

```python
import pdfplumber

with pdfplumber.open("document.pdf") as pdf:
    text = pdf.pages[0].extract_text()
```

For advanced form filling, see [FORMS.md](FORMS.md).
````